The Kubernetes Secrets of a Helm install of a Claude Enterprise MCP tunnel are `mcp-tunnel` (certificate authority, or CA, and server certificate stored by setup), `tunnel-connect` (connect token), `tunnel-setup` (setup token), `tunnel-ca` (your own CA) and `tunnel-tls` (your own server certificate). A name changes when you replace a connect token or your own CA. When removing the install, list the Secrets and edit the delete command to name each one found:

```bash
kubectl -n mcp-tunnel get secrets
kubectl -n mcp-tunnel delete secret mcp-tunnel tunnel-connect
```